If a CAPTCHA appears while Claude is browsing, in Claude in Chrome or Claude Desktop's built-in browser for example, the default on Team and Enterprise plans is that the user completes it personally. The **Let Claude try** choice becomes selectable only after the organization enables a setting that starts out off and that isn't offered to organizations with HIPAA enabled. That setting is **CAPTCHAs and other human checks**.